**Five mistaken beliefs about hill-climbing an eval**

Hill-climbing improves a Claude-powered app by repeated edits against a fixed eval. Each belief below leads to wasted rounds.

**"The goal is just a label."** It determines three things: the primary target that the analyzer examines each round, the metric that the stopping condition refers to, and the guardrails. Every recorded metric other than the target becomes a constraint that must not regress outside noise.

**"Cost is tracked only if we chose to display it."** For a cost goal, `cost_usd` must appear in `perf_fields` in `_state.json`, the loop's state file, regardless of which columns were selected when the eval was built. A latency goal requires `latency_s` in the same way.

**"If the feature runs during the eval, the eval measures it."** Test that by disabling the mechanism and rerunning. When the score hardly falls, the eval is measuring something else, and no tuning of that mechanism will appear in it.

**"Low rescore noise means small differences are real."** This fails when the tuned prompt builds an artifact, such as a retrieval index, that the eval then reads. In one climb, rescore noise on the train mean was near ±1.4, yet three builds from an unchanged prompt spanned about 7 points. All edits had been judged against one baseline build, so none could be told apart from the default.

**"More reps will average that out."** Reps over a single build cannot see build variance. If the spread between builds exceeds a plausible one-edit effect, build K times per variant and compare build-pooled means, or move the lever closer to the score.